A copywriter asks dozens of throwaway questions a day, such as rhymes and synonyms. He deletes each conversation afterward so that his history and search results stay useful.

Incognito chats remove that step. Claude Desktop v20.10192.0 (2026-12-29) added `incognitoChatsEnabled` for third-party (3P) deployments, off by default. When an administrator set it to `true`, users could start chats that stayed out of their history, memory, search, and the organization's telemetry. On the user's computer, Claude deleted these chats when it quit or, after a crash, when it next started. The model provider still got what users sent in them. The copywriter needs his administrator to turn the setting on, and he should copy out any line worth keeping before he quits Claude.